Before it has run, a step up in model size or in effort level has no known cost per task on a Claude API workload, even though both count as paid levers (latency changes that cost more). The way out is to run the option briefly and let the measured cost decide. In a measured latency search, that brief run is the quick first pass of the model x effort x thinking sweep, and the cost it records is the figure the option is judged on.